**Automatic caching as the default for multi-turn conversations**

Automatic caching, set with a top-level `cache_control` field on a Claude API request, is the right default for multi-turn conversations on models and platforms that offer it. The multi-turn placement pattern puts a cache breakpoint on the last content block of the newest turn, so each later request reuses the whole prior conversation as a cached prefix. Automatic caching delivers that pattern with no marker bookkeeping, because the system advances the breakpoint as turns are added.